**Decision guide: where an Agent Skill comes from and how to make it**

An Agent Skill is a reusable capability for Claude, built from files and folders. Two questions settle how to get one.

**Question 1: Whose way of working should the skill reflect?**

- *A common workflow.* Start with what is already there, since Claude comes with built-in skills for common workflows. Anthropic says that Claude can handle the essentials every team needs.
- *Your organization's procedures.* Add them as skills. Anthropic presents this as packaging a company's procedures, best practices and institutional knowledge, with two stated results: teams work consistently, and new members get expert-level results from day one.
- *Your own habits.* Build a skill from scratch for how you personally work.

**Question 2: If you are creating the skill, who assembles it?**

- *Let Claude do it.* Describe what you want. Claude then generates the folder structure, formats the SKILL.md file and bundles your resources.
- *Do it yourself.* Anthropic offers this route to developers who want full control. A skill is just a folder with a SKILL.md file, and that file contains instructions written in Markdown. You can add reference files, executable scripts or code, whatever Claude needs to do the job.

Both answers to the second question involve the same parts, a folder and a SKILL.md file. They differ in who produces those parts: Claude, working from your description, or you, writing the Markdown and adding the supporting files directly.